`TypeError: Cannot read properties of undefined (reading 'messages')` is an error that developers using Claude's prompt caching can meet in the Anthropic TypeScript SDK. The typical triggers are an SDK upgrade or an outdated code example. Prompt caching is available on `client.messages`, without the beta prefix, so the call needs to be rewritten.

Replace this:

```typescript
client.beta.promptCaching.messages.create(/* ... */);
```

With this:

```typescript
client.messages.create(/* ... */);
```